**Q: I keep seeing "CLAFTS" in a story about Anthropic's sales team. It's a bot that auto-sends replies to customers, right?**

Not quite: CLAFTS writes drafts, and they wait for a person to review them. The name is short for Claude Drafts. It is an application that lives inside Gmail and uses the Claude API to draft replies to customer emails. Jared Sires, then an account executive at Anthropic, built it with Claude Code even though he had no coding experience. As Anthropic's June 5, 2026 article describes it, by the time Sires opens his drafts folder at the end of the day, the responses are waiting there for review.